Published costs for a two-model coding agent don't match the estimate that a developer at a campsite-booking service worked out by hand. She had applied the same discount for repeated context to every call.

Anthropic's internal agentic-coding benchmark prices two kinds of call differently, mirroring how a customer's organization is metered:

- Each agent-loop request counts its prior prompt as a prompt-cache read and its new tokens as a 5-minute cache write, taken from the run's own usage records.
- Each advisor call, in which the working executor model consults a second model such as Claude Fable 5.1, uses no cache and is priced from its recorded tokens.

All figures use list prices and are per attempt, not per solved task. To reproduce them, she should split her estimate into those two groups, drop the cache discount from advisor calls, and use each model's own cache-read price, since it differs by model.